Knitters work through sweater patterns with an assistant over many evenings. After the app condenses a long chat, the exact stitch counts from the last few rows become a vague paraphrase, and people lose their place.

Keep-tail compaction in the Messages API solves this. It is a kind of on-demand compaction, in which Claude writes a summary of earlier messages when the application asks. It summarizes only the older turns and keeps the last few turns word for word after the summary.

The kept turns may contain thinking blocks, where Claude worked through a problem before answering. On models with preserved thinking, the feature that governs when Claude uses thinking blocks from earlier turns, those blocks can stay valid after on-demand compaction. This holds only under stated conditions, so the developer should check them first.